Environment variables from different admin sources are merged one variable at a time in Claude Code, through the `env` key, regardless of whether `managedSourcesBehavior` is `"first-wins"` or `"merge"`. Organization-provided MCP servers have a rule of their own in `"merge"` mode, which needs v2.1.242 or later: the names from all sources are gathered, and a name defined twice gets the complete entry from the higher-ranked source. The key holding those servers is `managedMcpServers`.